**Q: I maintain an MCP SDK that already handles `subscriptions/listen`. Do I need to write completely new stream handling for `events/stream`?**

Much of the machinery can be shared. SEP-3415, the Model Context Protocol (MCP) Events extension proposal created 2026-10-05, makes `events/stream` (the long-lived request used for push delivery) a separate request, yet has it follow the `subscriptions/listen` conventions so that SDKs can reuse their implementation. Three conventions carry over. The confirmation comes first. Every notification carries `io.modelcontextprotocol/subscriptionId`. A graceful close ends with an empty result. What differs is that each `events/stream` request holds one subscription, with its own arguments and cursor.